**Provider IDs that don't trigger `[claude-code:unrecognized_model]`**

The `[claude-code:unrecognized_model]` line, Claude Code's report of a model ID it doesn't recognize, is skipped for provider IDs that resolve to a recognized model. Examples are Amazon Bedrock `us.anthropic.claude-...` IDs, Google Cloud's Agent Platform IDs with an `@` version suffix, and Microsoft Foundry deployment names that contain a Claude model ID. With an Amazon Bedrock application inference profile ARN, Claude Code checks the model behind the ARN and not the ARN itself. An ARN it can't resolve, such as a mistyped one, produces no line.